`device-control-aggregate-document` is where the Allotrope Simple Model (ASM) keeps instrument settings used during measurement. The Field Classification Guide in the instrument-data-to-allotrope skill of Anthropic's bio-research plugin says a value belongs there if it is a configurable instrument parameter that affects measurement. Its fields include `sample-volume-setting` (injection volume), `detector-wavelength-setting`, `compartment-temperature`, `flow-rate`, `exposure-duration-setting`, `detector-gain-setting` and `illumination-setting`.